Resending a declined Claude API request to a different model carries a cost that is easy to overlook. The second model's prompt cache starts cold, so the retry has to write the prompt into it. A developer who handles refusals in their own code can avoid that expense on models that return a token, and the way to do so is to redeem fallback credit.